**Q: I've worked with Salesforce for years, and purpose-built tools never cover everything. What does Blackthorn Forge MCP give Claude when a request falls outside them, and can that fallback change data?**

Blackthorn calls its answer an "escape hatch," and it consists of two tools in Blackthorn Forge MCP. The first is a query tool for SOQL, Salesforce's query language. It is SELECT-only, so it reads data and does not modify it, and it is LIMIT-enforced, so the number of results a query returns is capped. The second is an object-describe tool, which describes a Salesforce object. Blackthorn offers the pair for anything the server's other event tools don't cover.